# Troubleshooting: an admin page is missing or locked on Claude Enterprise

These cases apply to Claude Enterprise plan organizations. Admin permissions are set on the Permissions tab of a custom role and apply to members whose role is "Custom."

**Symptom: a whole section is absent from organization settings.**
This is expected behavior. Claude shows a member only the sections that their admin permissions cover, and anything else is left out of their view. Find the permission that the page requires and grant it on a role assigned to one of the member's groups.

**Symptom: Analytics was granted, yet organization settings shows no Analytics page.**
The member is looking in the wrong place. With the Analytics (View) permission, the page is opened by choosing Analytics in the user menu.

**Symptom: the Projects page loads, but nothing can be changed.**
Projects is where the new version of projects is switched on or off and where the roles that may use it are chosen. Changing it takes Owner access (Manage). Admins, and custom roles that can manage members, get a read-only version. Owner access is a beta permission that gives a custom role all the admin permissions of an Owner.

**Symptom: an Admin can't open Claude Meetings (beta).**
The Claude Meetings (beta) page also requires Owner access (Manage). Unlike Projects, it's closed to the built-in Admin role, which can't open it.

**Symptom: Owner access is on, but the member still lacks these pages.**
Check two conditions: the member's role must be set to "Custom," and the member must belong to a group that the role is assigned to. A member with the built-in User or Admin role keeps only the access that role grants.